**Why `lsof` matched a rule meant for `ls`**

If a Claude Code Bash permission rule intended for directory listings also matches `lsof`, look at the character before the wildcard. Written as `Bash(ls*)`, the rule accepts text attached straight to `ls`, so a different program whose name begins with those letters qualifies. Adding a space excludes `lsof` while still matching `ls -la` and `ls` on its own. The form to use for that narrower result is `Bash(ls *)`.